A developer at a language school, Luca, keeps his practice chats as a plain list of strings: a learner's line, Claude's line, the learner's next line. He wants to send that list back to Claude through the Anthropic API, but nothing in it marks who said what.

Messages in a conversation history need roles. Each entry has a `role` and a `content`. What the person wrote gets the "user" role, and an earlier reply from Claude gets the "assistant" role. In Python, where `text` holds the words of the message, the two shapes are:

```python
{"role": "user", "content": text}
{"role": "assistant", "content": text}
```

Luca converts each learner line to the first shape and each of Claude's lines to the second. He then sends the complete list with every request, because the API stores no messages between calls.